A software consultancy sells a warehouse assistant with 400 tools, and each client wants it on a different cloud. The lead developer needs to know where Claude can look tools up on demand, and whether a planned move to Managed Agents would keep that ability.

The tool search tool is available on every model through the Messages API on these platforms:

- Claude API
- Amazon Bedrock
- Claude Platform on AWS
- Claude Models on Google Cloud, both Anthropic managed and Google managed
- Microsoft Foundry

Two restrictions affect the plan. On Amazon Bedrock (`bedrock-runtime`), tool search works only through the InvokeModel API and not the Converse API, so a client on that endpoint needs InvokeModel calls. Tool search is also not available in Managed Agents, so the assistant should stay on the Messages API to keep using it.